A plain `localhost` redirect is one of the development options in the Zoom plugin's OAuth guide for developers who have no redirect endpoint yet:

```text
http://localhost:3000/oauth/zoom/callback
```

If the local app does not handle the callback, the browser may show a failed page load. The `code` and `state` values can still be copied from the browser URL and pasted into Claude or the terminal flow. The option needs no tunnel and no third-party capture service, and the authorization code stays on the machine. Its costs are a manual copy/paste step every time and no automatic code exchange or refresh.